`client.messages.batches` is where the Anthropic Python SDK supports batch processing. Its `create` method takes `requests`, an array in which every object has a `custom_id` identifier and a `params` object. The `params` are the same request parameters as in the standard Messages API, such as `model`, `max_tokens` and `messages`.

```python
from anthropic import Anthropic

client = Anthropic()
client.messages.batches.create(
    requests=[
        {
            "custom_id": "my-first-request",
            "params": {
                "model": "claude-opus-5-6",
                "max_tokens": 1024,
                "messages": [{"role": "user", "content": "Hello, world"}],
            },
        },
    ]
)
```